**A subagent whose refusals never reach a second model**

In an agent built on the Claude API, the main loop recovers from refusals by falling back to another model, but a subagent's declined requests are never retried. The subagent is sending its requests without fallback, a gap that a background worker or a retry handler can have too. If the setup is client-side, check which methods that code calls: only calls to the beta Messages methods are handled by the client-side fallback middleware.